**`mcp.ToMessage` in the Claude API Go SDK v2**

`mcp.ToMessage`, a function in the Go SDK's `mcp` package that produces a message, accepts two roles in v2: `user` and `assistant`. Given any other role, it returns an `*mcp.UnsupportedValueError`. This differs from v1, which copied whatever role it received into the message. The v2 release is the first Go major version to send API version `2026-10-21`.